**After the thread ID comes one word, not two**

When reading a single thread's events over HTTP in Claude Managed Agents (beta), put `stream` directly after the thread ID, which gives `GET /v1/sessions/{session_id}/threads/{thread_id}/stream`. Inserting `events` in between copies a suffix that belongs only to the session-level endpoint, `GET /v1/sessions/{session_id}/events/stream`, and produces `/threads/{thread_id}/events/stream`, which the API does not offer. A 404 on a stream URL points to a wrong path like this one, a wrong ID, or a request sent with no managed-agents beta header at all.